**I said "some quality loss is fine" but gave no number. Where's the floor?**

At your eval's passing score. When a latency change can alter a Claude API application's answers, as a smaller model or lower effort might, it is judged on the project's eval. By default the change must score no worse than today, within normal run-to-run noise. Once a drop is allowed, the lowest acceptable score is a number that the application's owner sets, and the eval's passing score applies when no number is given. If you want a different floor, state it before the candidates are judged. With no eval at all, quality can't be checked, and timings are labeled "quality not checked".